**Half a tool call is never safe to execute**

Claude's turn can pause while it is still writing a call to one of your tools, which leaves that call incomplete. Don't parse it, and don't execute it. Calls that did finish have to wait too: return their `tool_use` blocks among the complete blocks when you resume, without any `tool_result`. On the Claude API's Resumable Messages beta, execution of client tools starts only when a response's `stop_reason` is `tool_use`.